`programs.efs` is the user profile field that shows a customer's Enterprise Frontier Safeguards (EFS) approval. C# and Go name it `Programs.Efs`. A platform reads it after retrieving the profile with `GET /v1/user_profiles/{id}`. In the Python SDK, with `profile_id` holding the customer's user profile ID:

```python
client = anthropic.Anthropic()

profile = client.user_profiles.retrieve(profile_id)

print(profile.programs)
```

A `null` value, which Python represents as `None`, means the customer has no EFS status.